`"anthropic"` and `"custom"` are the two `type` values for entries in an agent's `skills` array in Claude Managed Agents (beta). An `anthropic` entry attaches an Anthropic skill by its `skill_id`, such as `xlsx`. A `custom` entry attaches a custom skill, shown here with an ID and a `version` string. One CreateAgent body can mix both kinds, up to 500 skills.

```json
{
  "skills": [
    { "type": "anthropic", "skill_id": "xlsx" },
    { "type": "custom", "skill_id": "skill_abc123", "version": "1" }
  ]
}
```